**Sending a version and a workspace ID when listing files**

A request that lists files through the Claude API can state a version and a workspace ID as HTTP headers. The version goes in `anthropic-version` and the workspace ID in `anthropic-workspace-id`. List Files (`GET /v1/files`) accepts both as optional strings. A call on Claude Platform on AWS shows the two used together:

```bash
curl https://aws-external-anthropic.$AWS_REGION.api.aws/v1/files \
    -H 'anthropic-version: 2026-10-21' \
    --aws-sigv4 "aws:amz:$AWS_REGION:aws-external-anthropic" \
    --user "$AWS_ACCESS_KEY_ID:$AWS_SECRET_ACCESS_KEY" \
    -H "x-amz-security-token: $AWS_SESSION_TOKEN" \
    -H "anthropic-workspace-id: $ANTHROPIC_AWS_WORKSPACE_ID"
```